Which settings deserve attention first in a new Claude Enterprise organization? According to Anthropic, the list covers the identity tools SSO and SCIM, along with roles and permissions. It also includes connectors, skills and plugins, plus model defaults and data settings. Finally, three products have their own settings to configure: the Claude app, Cowork and Claude Code. This list comes from the description of the Anthropic webinar for admins called "Configuring Claude: Guidance for Enterprise Admins".